The founder of a small hot sauce company knows that some of her customers have agreed to share what they buy at big stores, and she would like to question that data directly. She also wants a say in which stores are offered for sharing.

Subtotal: For Brands, a plugin listed in the Claude marketplace, covers both jobs. It lets a brand ask questions about the verified retail purchases that its customers share with it, and it lets the brand manage which retailers appear in Subtotal Link, where each enabled retailer has its own URL. The listing is at claude.com/marketplace/plugins/subtotal and carries an "Add to Claude" button. To use the plugin, she needs a Subtotal account with an active plan, and she signs in with her Subtotal dashboard credentials and chooses the team to connect.